A setup guide for a museum audio-guide project tells new teammates to "sign in and pick the right one from the list." Several of them have picked wrongly and then couldn't find the project's resources from the terminal.

The list they see is the workspace picker of the `ant` CLI. The CLI stores each sign-in under a profile, and the first sign-in under a profile asks for a workspace in the browser. People who belong to more than one Claude Console organization choose the organization first. The issued token is scoped to the chosen workspace, so `ant` can only see resources belonging to it.

The guide can remove the guesswork by giving the workspace ID in the command, which selects the workspace directly and skips the picker:

```bash
ant auth login --workspace-id wrkspc_01...
```